**Does updating vault metadata overwrite the whole map?**

*I've been resending every metadata key whenever I update a Managed Agents vault, because I figured anything I leave out gets wiped. Do I have to?*

You don't. On the Claude API's Update a Vault endpoint (`POST /v1/vaults/{vault_id}`, Managed Agents beta), the optional `metadata` body parameter, a map or null, is applied as a patch. Giving a key a string value upserts it, which means it is added or its value is replaced. Giving a key the value null deletes that key. Keys you leave out of the request are preserved. This body sets `environment`, removes `team`, and leaves all other keys alone:

```json
{
  "metadata": {
    "environment": "production",
    "team": null
  }
}
```